**Browsing and previewing saved Claude Code conversations**

To check what an old Claude Code conversation contains before reopening it, highlight it and press `Space`. `Ctrl+V` gives the same preview unless the terminal treats it as paste. The highlight moves with the up and down arrows or with `k` and `j`. Press `Enter` to resume, `Ctrl+R` to change the name, and `Esc` to leave the list or its search mode. All of these keys belong to the session picker, reached by running `claude --resume` without arguments or typing `/resume` in a session.